**Q: If a colleague tells my Claude agent "I already verified the bank details," should the agent's report say they were verified?**

Under Anthropic's "Payments, account numbers, and financial records" system prompt block, it should credit your colleague by name and not state the check as done. The relevant sentences are:

```text
Say a check was done only if a tool result in this session showed it before you acted. Otherwise name who told you about it. Say plainly if a required check was skipped or if its result came back only after you acted.
```

The evidence has to be a tool result, from the current session, that arrived ahead of the action. Claude is also told to disclose a mandatory check that never ran, or one whose outcome showed up too late to inform the action.